Who assembles the finished message from a Claude stream in Go, the application or the SDK? The answer follows the streaming style. On a plain stream in the Claude API Go SDK the application does it, starting from `anthropic.Message{}` and calling `message.Accumulate(stream.Current())` for each event. Under the streaming tool runner, a beta feature, the SDK builds each message itself, so no manual accumulation is needed. After iterating, the application picks up the last message with a single call:

```go
message := runner.LastMessage()
```